**Troubleshooting Message Batches results in the Anthropic Python SDK**

These entries cover the beta calls under `client.beta.messages.batches`, which process Messages requests asynchronously.

*The script tries to read results while the batch is still `in_progress`.* Wait for `processing_status` to reach `"ended"`, and only then iterate over `client.beta.messages.batches.results(batch_id)`. The Claude Cookbook batch example (October 8, 2024) polls first and gates result handling on the status. Its four-request run ended roughly 17 seconds after creation, and its `expires_at` was exactly 24 hours after `created_at`.

*The batch ended, and the code treats every request as answered.* The batch status and each request's outcome are checked separately. The example handles four values of `result.result.type`: `"succeeded"`, `"errored"`, `"canceled"` and `"expired"`. It reads `result.result.message` only for `"succeeded"`.

*The first content block holds no answer text.* A succeeded message can open with a thinking block. The example, whose requests use `claude-sonnet-5-5`, filters for the block whose `type` is `"text"`.

All three fixes together, where `client` is `anthropic.Anthropic()` and `response` came from `client.beta.messages.batches.create`:

```python
import time

def monitor_batch(batch_id, polling_interval=5):
    while True:
        batch_update = client.beta.messages.batches.retrieve(batch_id)
        if batch_update.processing_status == "ended":
            return batch_update
        time.sleep(polling_interval)

def process_results(batch_id):
    for result in client.beta.messages.batches.results(batch_id):
        if result.result.type == "succeeded":
            text = next(b.text for b in result.result.message.content if b.type == "text")
            print(text[:200])
        elif result.result.type == "errored":
            print("Request errored")
        elif result.result.type == "canceled":
            print("Request was canceled")
        elif result.result.type == "expired":
            print("Request expired")

batch_status = monitor_batch(response.id)
if batch_status.processing_status == "ended":
    process_results(batch_status.id)
```